`github.com/anthropics/anthropic-sdk-go/v2` is the import path of the Anthropic Go SDK, fetched with `go get github.com/anthropics/anthropic-sdk-go/v2`. Requests to the Messages API on Claude Platform go through `client.Messages.New`, which takes a context and an `anthropic.MessageNewParams` value and returns a message and an error. `anthropic.ModelClaudeOpus5_6` picks Claude Opus 5.6, and `message.Content` contains the reply.

```go
package main

import (
	"context"
	"fmt"
	"log"

	"github.com/anthropics/anthropic-sdk-go/v2"
)

func main() {
	client := anthropic.NewClient()
	hello := anthropic.NewTextBlock("Hello, Claude")
	params := anthropic.MessageNewParams{
		Model:     anthropic.ModelClaudeOpus5_6,
		MaxTokens: 1024,
		Messages:  []anthropic.MessageParam{anthropic.NewUserMessage(hello)},
	}
	message, err := client.Messages.New(context.TODO(), params)
	if err != nil {
		log.Fatal(err)
	}
	fmt.Println(message.Content)
}
```